How can a solo developer check that her library-acquisitions agent never touches its earlier turns? The agent runs on Claude Fable 5.1, and the harness that builds its requests reformats dates and titles in several places.

The check matters because the Claude API's prefix check passes a thinking block only while the system prompt, tool list and earlier messages are unchanged. One audit is to capture the exact requests the harness sends over a few normal turns and compare neighbors. Each request should be the same as the previous one up to the newly appended turns. In plain Python, with `prev` and `curr` as two consecutive captured request bodies:

```python
n = len(prev["messages"])
assert curr.get("system") == prev.get("system")
assert curr.get("tools") == prev.get("tools")
assert curr["messages"][:n] == prev["messages"]
```

A failed assertion points to an edit, which she can then trace back to the code that made it.